`--checkout-hook-timeout-min` controls how long a checkout hook may run on a Claude Code self-hosted runner. Claude Code 2.1.307 changed checkout hooks so that they are stopped after 30 minutes by default, and a stopped hook fails the session's setup. If a hook needs longer than that, the changelog says to raise the option's value or set it to `0`:

```
--checkout-hook-timeout-min 0
```